**Questions and answers: OpenShell features that openshell-policy has not adopted**

The openshell-policy reference in anthropics/claude-quickstarts builds a signed network ceiling, proofs and a record around NVIDIA OpenShell sandboxes for Claude Managed Agents. Some OpenShell features it leaves unused are planned, and others already exist in version 0.1.2.

**What is planned upstream?** RFC 0002, titled "Agent-Driven Policy Management", plans pieces that the reference currently builds itself. The architecture document advises switching to the upstream version as each one ships.

| Upstream piece | What it would replace |
|---|---|
| Organization ceiling and `trusted_agent_within_ceiling` approval mode | The ceiling proof in `grow`, and approving through the gateway API |
| `ephemeral_lease` durability | Part of `shrink`: automatic expiry of session grants |
| `promoted_policy_artifact` | The write path of `promote` |

**What does the document want to prototype next?** Gateway interceptors, which 0.1.2 includes but the reference has not tried. They would give the ceiling check a home at the gateway, where it would apply to every write to a sandbox's policy, even `rule approve` and `policy update` run by a person. The document regards this as closing the design's largest gap.

**What else is available and unused?** Credential injection at egress. By the document's account, the 0.1.2 supervisor supports providers attached to a sandbox and endpoints bound to them through `credential_binding`. It swaps placeholders in headers and query strings, with bodies and WebSocket messages optional. It can re-sign requests with SigV4 and perform OAuth token grants, among them token exchange using the supervisor's SPIFFE JWT-SVID. A supervisor unable to enforce endpoint bindings receives no static credentials from the gateway.